A hobbyist has laid out a Windows dialog for her chess club's video matches: a start button and two panels, one for each player. She has to decide which dialog message triggers which piece of video work.

The Zoom plugin's Win32 dialog pattern for the Zoom Video SDK splits it across two messages in the dialog procedure:

```cpp
case WM_INITDIALOG:
    InitializeZoomSDK();
    PopulateDeviceLists(hDlg);
    return TRUE;
    
case WM_COMMAND:
    switch (LOWORD(wParam)) {
    case IDC_START_VIDEO:
        g_pSDKManager->StartVideo();
        
        // Get HWND of video panel control
        HWND selfVideoHwnd = GetDlgItem(hDlg, IDC_SELF_VIDEO);
        g_pSDKManager->StartVideoPreview(selfVideoHwnd);
        
        HWND remoteVideoHwnd = GetDlgItem(hDlg, IDC_REMOTE_VIDEO);
        g_pSDKManager->SubscribeRemoteVideo(remoteVideoHwnd, "");
        break;
    }
```

On `WM_INITDIALOG`, the dialog initializes the SDK and populates the device lists. On the start-video `WM_COMMAND`, it calls `StartVideo()` on the app's SDK manager object, then uses `GetDlgItem` to fetch each panel's window handle (HWND). The self panel's handle goes to the preview method and the remote panel's handle goes to the subscribe method, since the SDK renders into those windows.